A yacht builder keeps a spreadsheet that maps Cowork cloud sessions to hull numbers, filled in by hand each Friday so that costs reach the right build.

At eligible Claude Enterprise organizations, tags can replace it. A user can set a tag, such as a cost code, on a session that they own and that isn't in a project. Both remote session endpoints of the Compliance API return a `tags` object in the same format as a chat's:

```json
{
  "tags": {
    "cost_code": "CC-4410"
  }
}
```

`GET /v1/compliance/apps/sessions/remote` includes it on each listed session. For a single session's current tags, call `GET /v1/compliance/apps/sessions/remote/{session_id}/messages` and read `session.tags`.

Plan for one failure mode. When the API can't read the tags of even one session, the entire request returns a 503. Retry it with backoff.